**Orchestrator strategy on routine BrowseComp problems**

An orchestrator is a Claude Platform architecture in which one model delegates to a worker model. Anthropic measured one on 10 problems from the BrowseComp browsing benchmark:

| Cost per run (USD) | Claude Fable 5 orchestrator, one Claude Sonnet 5 worker | Claude Fable 5 alone |
| --- | --- | --- |
| Average | $6.45 | $11.99 |
| 90th percentile | $12 | $33 |
| Most expensive | $42 | $84 |

The problems were chosen because both configurations had already solved them, and the delegated runs are those same selection runs. Delegated figures carry a measurement band of about 20%.